**A "rewrite this summary" button for call notes**

A video-call app sends participants a Claude-written summary after every meeting. The developer wrote the instructions, and users can't add to or change them. Customers are now asking for a custom instructions field, a box for requesting edits, and a chat about the meeting.

Today the feature is a non-promptable meeting recap on Claude Platform, where offerings are classed as promptable or non-promptable by what end customers can do. The reason is limited instructions: only the developer writes them. A recap becomes promptable if end customers can get open-ended output by tailoring the instructions in their own words, by prompting edits to the recap, or by opening a chat. Each requested addition matches one of those routes. If the developer ships one that yields open-ended output, the recap should be reclassified as promptable.